Linked billing works on the Messages API (`/v1/messages`) with an exception for billable code execution. This beta feature of Claude Platform OAuth lets an app charge Claude API requests to a customer's Claude organization, but a customer-billed request that uses billable code execution features is refused with a 400. Send that request as one your own organization pays for. Paying yourself isn't open to organizations that Anthropic has limited to billing customers: their model requests that don't bill a linked user profile are refused with `linked_billing_required`.